**New to this. What do I need to install before Claude can give me a morning briefing from Slack, Notion and our team dashboard?**

The briefing is built in Cowork, Claude's workspace for connecting to your tools, and setup takes three steps:

1. Download Claude Desktop and start a Cowork session. With remote sessions, whose availability depends on your plan, you can go to Claude.ai instead.
2. Add connectors, the integrations that link Claude to your tools, for Slack, Notion and anything else you want covered.
3. Install Claude in Chrome and add it as a connector. This is what gives Claude access to the dashboard.

After that, describe the briefing you want in your first prompt.